**We're moving our Claude for commerce merchant agent from the Messages API to Claude Managed Agents. What replaces the approve button? Could operators just reply "yes" in chat?**

A chat reply won't work on any runtime: an approval typed in chat approves nothing. Each write that the merchant agent proposes is a staged change, and it applies only after a person approves it outside the conversation. The mechanism depends on the path:

| Path | How a person approves |
| --- | --- |
| Messages API | A button in the merchant portal |
| Claude Agent SDK | A confirmation prompt in the console |
| Claude Managed Agents | An always-ask permission policy on the apply tool |

After your move, the always-ask permission policy on the apply tool fills the button's role.